Grouping tool calls by the script that issued them takes one shared value. In programmatic tool calling on the Claude API, which needs the code execution tool at `code_execution_20260120` or later, a finished run ends with a block like this:

```json
{
  "type": "code_execution_tool_result",
  "tool_use_id": "srvtoolu_xyz789",
  "content": {
    "type": "code_execution_result",
    "stdout": "Analysis complete. Top 5 customers identified from 847 total records.",
    "stderr": "",
    "return_code": 0,
    "content": []
  }
}
```

Any earlier `tool_use` block with `srvtoolu_xyz789` in `caller.tool_id` belongs to this run. That value is the `srvtoolu_...` ID of the code execution call.